close-month, the month-end skill in Anthropic's small-business plugin, closes the books before it forecasts and gives a reason for that order. A forecast run on raw books inherits every miscoded expense and every unmatched settlement. Run after the close, it rests on payment-timing history that is real and a fixed-cost floor that is right. The skill tells Claude to state this reason in its output and notes that one line is enough.